**Eighty files and 25 threads**

An agent in Claude Managed Agents (beta) asked to review 80 files in parallel cannot give each file to a roster agent simultaneously, because only 25 child threads fit in a session at one time. Direct delegation would mean several rounds. There is a way to complete all the pieces with no such rounds: the agent starts a dynamic workflow run, which the server carries out in the background. Since all the agents in that run consume tokens, the session should have a budget.